On Monday morning, Devon, a customer support lead at an outdoor gear shop, has a buyer asking why a tent ordered last week hasn't shipped. He isn't sure what he can reasonably put to Claude about it.

The Pipe17 connector listing in the Claude marketplace suggests several questions, and Devon's is the first of them: ask Claude why an order is stuck and which exceptions it has. The listing also suggests asking what inventory a SKU (a product's stock-keeping code) has at every location, how the account's routing rules are set up, and how a field maps between Pipe17 and a connected system. Devon could start with the stuck order and its exceptions, then ask about the tent's stock across locations. Claude answers from the data in the Pipe17 account he signed in with.